The fsi-strip-profile skill, in the investment-banking plugin of Anthropic's anthropics/financial-services repository, requires a colored accent bar to the left of each quadrant header on a strip profile (company profile) slide. The bar is a narrow PptxGenJS rectangle filled with the company's brand color, and the 14pt bold header text starts at x=0.45:

```javascript
slide.addShape(pptx.shapes.RECTANGLE, {
  x: 0.3, y: 0.6, w: 0.08, h: 0.25,
  fill: { color: 'E31937' }  // Use company brand color
});
slide.addText('Company Overview', {
  x: 0.45, y: 0.6, w: 4.5, h: 0.3, fontSize: 14, bold: true, fontFace: 'Arial'
});
```